`anthropic.com/session-id` and `app.kubernetes.io/managed-by: cma-dispatcher` are the two labels that `cma-dispatcher` (anthropics/anthropic-cli) puts on every session handle it creates. A handle is a CMA session's SandboxClaim on the claim path or its Sandbox on the direct path, and it gets no lifetime that would delete the session's volume. An existing handle is reused only when it carries both labels for that session, and a suspended Sandbox is set back to running. Trust in the labels goes only as far as trust in the namespace's writers, since whoever can create claims can also label them.